A Zoom webhook event can concern a meeting that was never fetched through the REST API. The Zoom plugin's meeting dashboard example (`anthropics/knowledge-work-plugins`) still tracks it. After converting `payload.object.id` to a string for use as the meeting ID and finding no stored entry, its webhook handler creates a minimal one: `id`, `topic` from the payload, and empty lists for participants and events. Such a record is labeled `tracking_status: 'webhook_only'`.

```javascript
const meetingId = String(payload.object.id);
// ...
// Meeting wasn't pre-fetched, create minimal record
meeting = {
  id: meetingId,
  topic: payload.object.topic,
  participants: [],
  events: [],
  tracking_status: 'webhook_only'
};
```